**Can Claude answer questions from our own company docs instead of giving generic answers? Things like our internal processes and knowledge base.**

Yes. In Claude Enterprise, the feature for this is Enterprise Search. It connects your organization's internal knowledge bases and documents to Claude, which lets Claude give organization-specific answers. A question about one of your internal processes can then be answered from your own material.

Enterprise Search supports various file formats and integrations, so it isn't restricted to one kind of document or one connection. If you're planning a gradual rollout, one natural order introduces it after core features such as Projects, Artifacts and Connectors, as part of the intelligence features alongside Research.